Max Junestrand, CEO of the legal technology company Legora, stated his company's view of humans and AI in Anthropic's customer story: "At Legora, we have a strong belief that humans alongside AI will outperform even the very best AI tools alone, and outperform humans without AI." He also said that AI "is becoming fundamental to how legal work gets done and will reshape how law firms and in-house teams operate."